**Q: Just checking: in Zoom Phone, account settings and account policy have separate scopes?**

Correct. According to the granular OAuth scopes reference in the Zoom plugin for Claude (anthropics/knowledge-work-plugins), settings use the resource `settings` and policy uses the resource `policy`.

"Get phone account settings" maps to `phone:read:settings:admin` or `phone:read:settings:master`, and "Update phone account settings" maps to `phone:update:settings:admin` or `phone:update:settings:master`.

For policy, "Get account policy details" maps to `phone:read:policy:admin` or `phone:read:policy:master`, and "Update account policy" maps to `phone:update:policy:admin` or `phone:update:policy:master`. All four endpoints sit in the reference's Zoom Phone Settings table.